Anthropic-hosted cloud sessions of Claude Code restrict network variables that come from a settings file `env` block. Wherever you start the cloud session, Claude Code ignores the proxy variables (such as `HTTPS_PROXY`, `HTTP_PROXY` and `NO_PROXY`) from that block, along with these:

* `CLAUDE_CODE_CLIENT_CERT`
* `CLAUDE_CODE_CLIENT_KEY`
* `CLAUDE_CODE_CLIENT_KEY_PASSPHRASE`
* `NODE_EXTRA_CA_CERTS`
* `NODE_TLS_REJECT_UNAUTHORIZED`
* `CLAUDE_CODE_OAUTH_SCOPES`